A parking-garage operator's agent samples occupancy counts with a script meant to fire every ten seconds. The samples arrive unevenly, and during a chatty stretch of output the script seems to freeze.

Scripts in Claude Managed Agents with async tools (beta, header `managed-agents-2026-04-01`) don't control exactly when their calls run. The server can delay a call while other calls run or wait on you. It can also delay one while the agent responds, lists the thread's scripts, or ends one of them. Separately, the server can pause scripts while the agent has a lot of unread output, which matches the freeze.

The developer has two practical adjustments. The command that takes each sample can record the time it actually ran, so the data doesn't assume fixed spacing. The scripts can also print short summaries rather than every reading, leaving the agent less to read.